The Plugin Developer Toolkit (plugin-dev) for Claude Code features 7 specialized skills. Between them they cover hook development, MCP server integration, plugin structure and settings, slash command creation, agent development, and skill authoring. These subjects are all parts of building a Claude Code plugin, which is what the toolkit exists for. It is listed in the claude.com plugin marketplace.